Some platforms have their own assistant and keep the questions put to it in the advisor's history. That record is never grounds for skipping the platform when Anthropic's Claude for Financial Advisors plugin collects data on a household's alternative investments and liquid holdings. Querying the assistant is classed as a read of the platform, whether or not the question is retained. The rule appears in the plugin's alts-brief skill.